**Q: I'd rather not paste an API key into my shell. Am I right that I can just log in with the ant CLI and the knowledge-wiki quickstart will pick that up?**

Yes. The knowledge-wiki quickstart in anthropics/claude-quickstarts supports two ways to authenticate: exporting an API key, or an interactive login with the ant CLI.

```bash
# Either an API key…
export ANTHROPIC_API_KEY=...

# …or an interactive login
ant auth login
```

The login route needs ant version 2.0 or later, and `ant --version` prints the version you have. Running `ant auth login` stores a profile, which the Anthropic SDK finds on its own, so the notebook needs no credential arguments. Use one method only: the quickstart's skill.md warns that an exported `ANTHROPIC_API_KEY` silently shadows the profile.